`token_generator_for_aws_external_anthropic` is the Python module that provides `TokenGenerator`, which creates short-term API keys (time-limited tokens made from AWS credentials) for Claude Platform on AWS. The token goes to the beta `AnthropicAWS` client the same way a key generated in the AWS Console does:

```python
from token_generator_for_aws_external_anthropic import TokenGenerator
from anthropic import AnthropicAWS

token = TokenGenerator(region="us-west-2").get_token()

client = AnthropicAWS(api_key=token, aws_region="us-west-2")
```

The SDK doesn't refresh the token. After it expires, generate another token and construct a new client.